**Q: To build a scANVI reference model, I go straight to SCANVI with my cell type labels, correct?**

Not in the label transfer workflow of the scvi-tools skill, which is part of the bio-research plugin in Anthropic's knowledge-work-plugins repository. That workflow first trains an scVI model without labels, and scANVI is initialized from it afterward. The reference data `adata_ref` is set up with its `counts` layer and `batch` column, the scVI model is created with `n_latent=30`, and it trains with `max_epochs=200`.

```python
scvi.model.SCVI.setup_anndata(
    adata_ref,
    layer="counts",
    batch_key="batch"
)

scvi_ref = scvi.model.SCVI(adata_ref, n_latent=30)
scvi_ref.train(max_epochs=200)
```

Cell type labels only enter at the next step, when scANVI is built from `scvi_ref`.